**The Update operation and when it creates a version**

Update is the lifecycle operation that edits an agent in Claude Managed Agents (beta). It generates a new agent version only when the configuration changes. An update that produces no change relative to the current version is detected as a no-op: nothing new is created, and the response is the existing version. One related rule still applies: a supplied `version` that doesn't match the agent's current version returns a 409, even if the fields sent equal the stored values.